Priya manages security operations at a logistics company that already runs CrowdStrike's Falcon platform. Her director has asked whether there is an AI analyst that works inside the tools they have, and whether it is built on Claude, since the company uses Claude elsewhere.

CrowdStrike® Charlotte AI™ fits both parts of the question. It is CrowdStrike's agentic security analyst, and it delivers its agentic capabilities across the Falcon platform, the same platform that Priya's team already works in. On the Claude Marketplace, Charlotte AI is listed as an "AI-native Cybersecurity Platform" that is "Powered by Claude." Priya can point her director to that listing, which carries a "Request to buy" option.